Lena maintains the backend of a sales-email assistant that calls Claude with one API key for everybody. Her company has set up "Eligible customers," "All other customers" and "Internal" workspaces in the Claude Console to offer zero data retention (ZDR) on Covered Models under Legacy ZDR, and she has to make each request land in the right one.

She has two options. She can create an API key in each workspace, or, if she uses a key scoped to her organization, she can send a workspace ID header on each request instead.

Either way, the routing decision lives in her product. For each Covered Model request, her code chooses the workspace based on whether that customer is eligible for ZDR: confirmed eligible customers go to "Eligible customers," and every other customer goes to "All other customers."